There are three ways to change how Anthropic's regulatory-legal plugin (in claude-for-legal) reflects a user's practice: tell a skill to record a new position, run setup again, or edit the profile file by hand. Skills prompt such changes by pointing out when an output relied on a default worth tuning. Plugin updates leave the configuration in place, which is why setup is needed only once. The practice profile is kept at:

```
~/.claude/plugins/config/claude-for-legal/regulatory-legal/CLAUDE.md
```